**What does the message that switches on an MCP server's tools mid-session actually look like?**

It is a `role: "system"` message containing a `tool_addition` block, which introduces tools from that point onward. The block wraps an `mcp_toolset` in a `tool_definition`:

```json
{
  "role": "system",
  "content": [
    {
      "type": "tool_addition",
      "tool": {
        "type": "tool_definition",
        "definition": { "type": "mcp_toolset", "mcp_server_name": "calendar" }
      }
    }
  ]
}
```

The server's tools become available with no edit to the `tools` array. This `mcp_toolset` is the same object you would place in `tools`, so `default_config` and `configs` are allowed. List the server's connection details in `mcp_servers`. The capability is in beta on the Claude Messages API and needs `inline-tools-2026-09-15` plus one of `mcp-client-2026-09-15` or `mcp-client-2026-11-21`.